Zero data retention (ZDR) is one of the data handling arrangements on Claude Platform, and Claude Managed Agents (beta) is not eligible for it. That status extends to the agent toolset, meaning built-in tools such as `bash`, `read` and `web_search`. A single exception exists: self-hosted Managed Agents under Legacy ZDR. Any other use of Managed Agents falls outside ZDR.